# Briefing: ChatAndBuild, a Claude Platform customer

**What the company makes.** ChatAndBuild is an AI-powered no-code platform for app development. "No-code" means that its users need no coding experience: they describe what they want in natural language and create sophisticated AI applications that way. The people who use it range from PE teachers to entrepreneurs.

**How Anthropic lists it.** Anthropic's customer case study places ChatAndBuild in the software industry, gives its size as small and its location as Europe, and names the Claude Platform as the product it uses. Christel Buchanan is the company's Founder and CEO.

**Reach.** The case study puts the user base at 140,000 people spread over 111 countries.

**Output.** With Claude, according to the case study, ChatAndBuild helped its users build 100+ AI applications each day. That work covered 40+ languages and relied on production-quality code generation.

**Speed.** For users building AI-powered platforms, the case study reports that ChatAndBuild with Claude cut app development time by 90%.

**Reading the figures.** All three sets of numbers are claims made in the case study. The 90% reduction is stated for a particular group, users building AI-powered platforms, and the 100+ figure is a daily count of applications. The case study refers to Claude throughout without naming a model version, so none of these results can be tied to a specific Claude model.